# Code review: a Python chat loop that uses the advisor tool

This Python SDK code uses the beta advisor tool, which lets a Claude Sonnet 5 executor consult `claude-opus-5-6` during a Messages API request.

```python
tools = [{"type": "advisor_20260301", "name": "advisor", "model": "claude-opus-5-6"}]

response = client.beta.messages.create(
    model="claude-sonnet-5",
    max_tokens=16000,
    betas=["advisor-tool-2026-03-01"],
    tools=tools,
    messages=messages,
)
text_only = [block for block in response.content if block.type == "text"]
messages.append({"role": "assistant", "content": text_only})
```

**Stop filtering the history.** The call is right, but `text_only` throws away the `advisor_tool_result` blocks, which should go back verbatim. This advisor returns `advisor_redacted_result`, and the server decrypts that block on the next request to put the advice in the executor's prompt. Round-tripping works the same for every advisor model. Replace the last two lines, then repeat the same call:

```python
messages.append({"role": "assistant", "content": response.content})
messages.append({"role": "user", "content": "Now add a timeout."})
```

**Log advisor errors.** A failed consultation does not fail the request. Look for results of type `advisor_tool_result_error` and record the code: `max_uses_exceeded` (turn cap reached), `too_many_requests` (rate limit), `overloaded` (capacity), `prompt_too_long` (transcript beyond the advisor's context window), `execution_time_exceeded` (timeout), `model_not_found` (advisor model not available), or `unavailable` (anything else).

**Add a counter if the conversation needs a ceiling.** The tool has no conversation-wide cap. Count calls in the client and remove the advisor from `tools` at the limit, leaving old result blocks in place. If thinking blocks are in the history, that request can receive a 400 unless `thinking.block_binding.prefix_mismatch_behavior` is `"drop_block"`, a beta setting under the `thinking-binding-controls-2026-08-01` header.